**I expected to type my password inside the Claude pane in PowerPoint, but clicking Log in only gave me a code. What is it for, and what if no browser window appears?**

Sign-in for Claude for Microsoft 365 in Claude for Government, where the add-in is in early access, happens in your default web browser, not in the pane. Selecting **Log in** does two things: the pane shows a short code, and the Claude for Government sign-in page opens in your default browser. If the browser doesn't open, select **Continue in browser** under the code. Near the end of the browser sign-in, you check that the code shown there matches the one in the pane. The code is valid for 10 minutes.